The direct-application path for Enterprise Frontier Safeguards (EFS) on Claude Platform replaces three standard onboarding steps: checking eligibility, marking the user profile as eligible, and waiting for approval. In their place, the platform creates a user profile if the customer lacks one, sends the application instructions, checks feature statuses on a schedule, sets up the customer's bucket and key, and then adds the user profile ID to every request. Up to that last step, the platform serves them as a customer without EFS.